`agent.message` is the Claude Managed Agents session event that carries the agent's message content. In the Claude PHP SDK, its `$event->content` property holds a list of blocks, and each block has a `type`. The readable text sits in `$block->text` on blocks whose type is `text`, so code walks the list and prints only those. In this loop, `$stream` is the session's event stream from `streamStream()`.

```php
foreach ($stream as $event) {
    match ($event->type) {
        'agent.message' => array_walk(
            $event->content,
            static fn($block) => $block->type === 'text' ? print($block->text) : null,
        ),
        default => null,
    };
}
```